**I always read 403 as "bad credentials". Is that true for MCP tunnel setup on Claude Enterprise?**

Only sometimes, so read the message beside the status in the setup log:

- `Permission denied`: run setup with a new setup token. You stored another API key, or your plan or compliance configuration rules out tunnels.
- `Tunnel management API is not enabled`: contact your Anthropic account team.
- Any other message: a new token doesn't help. Go through each restriction that your organization uses instead. For the IP allowlist and Tenant Restrictions, apply the fixes documented for `HTTP 403 Forbidden`, then run setup again.

Replacing the token is therefore the right move for just one of the three groups.